**We have one Managed Agents agent that the whole team shares. I want to try a different system prompt for a single run. A colleague says I have to create a second agent for that. True?**

Your colleague is mistaken. In Claude Managed Agents (beta `managed-agents-2026-04-01`), `model`, `system` and `tools` are normally set on the agent through `POST /v1/agents`, but a session can override them. To do so, use the `agent_with_overrides` form of the `agent` field when you call `POST /v1/sessions`.

The override holds for that session only, which matches a one-off trial of a new prompt. The same mechanism covers a different model or a different tool list. You still need an existing agent before you start the session, and the shared one you already have fills that role.